A team with tooling in several SDK languages will meet three spellings of one telemetry destination field. In Java or PHP code it appears as `traces.maxContentBytes`, and in C# or Go code as `Traces.MaxContentBytes`. Each takes a byte count, chosen to be a size that the observability platform receiving the Claude API's OpenTelemetry spans will accept. All of them refer to `traces.max_content_bytes`, which is set in the Admin API request that adds the destination along with the endpoint URL and headers.